**Q: Updating needs a version number, so I assume archiving a Claude Managed Agents agent does too. Which version do I pass in PHP?**

None. The PHP SDK's `$client->beta->agents->archive()` for Claude Managed Agents (beta) is called with the agent's ID alone, unlike `$client->beta->agents->update()`, where a `version:` argument follows the ID. The object it returns has an `archivedAt` property that records when the agent was archived.

```php
$archived = $client->beta->agents->archive($agent->id);
echo $archived->archivedAt->format(DateTimeInterface::ATOM) . "\n";
```

Here `$agent` is the object that `$client->beta->agents->create()` returned, and a stored agent ID works in place of `$agent->id`. The snippet assumes SDK 1.0.0 or later.